**A helper that ran in older Claude Code versions and no longer does**

Scripts using `claude -p` or the SDK once executed a project's MCP header command with no trust check at all, and interactive sessions accepted trust given to a parent folder as sufficient. That was the behavior for project `.mcp.json` and local-scope servers in Claude Code releases earlier than v2.1.238. From that version on, the declaring project directory itself must be trusted. The command affected by the change is `headersHelper`, which supplies dynamic headers each time the server connects.